**Timeline: from 220 frontend tests to coverage of every layer**

This sequence follows two agent runs in riv2025-long-horizon-coding-agent-demo, Anthropic's archived AWS re:Invent 2025 demo of an agent that builds full-stack apps from GitHub issues. The account is that of the project's CLAUDE.md, in its status notes dated 2026-02-26.

**Issue #17: the symptom.** The agent built the backend correctly, working through shared, infra, backend and frontend in that order. Its test suite did not match. All 220 tests covered the frontend, and none covered shared code, infrastructure or the backend.

**Diagnosis.** CLAUDE.md named a hardcoded screenshot gate in `src/security.py` as the root cause. No test of any kind could be marked as passing unless it had a Playwright screenshot and a console file. Backend tests had no way to be verified, and the file concluded that the agent "rationally wrote only frontend tests."

**The fix, in commits on `kb/improved-harness`.** A new script, `frontend-scaffold-template/backend-verify.cjs`, was written to run shell commands and record the outcome in `-result.txt` and `-console.txt` artifacts. `src/security.py` gained a second verification path, which takes a `-result.txt` file in place of a screenshot when the file contains this sentinel, a fixed marker string:

```
VERIFIED_BY: backend-verify.cjs
```

**Issue #22: the result.** The run ended with 54 of 54 tests passing. By layer, there were 3 shared tests, 7 infrastructure tests, 6 backend tests and 38 frontend tests. By method, 18 were verified with backend-verify.cjs and 36 with Playwright variants. The build order was again correct: shared, then infra, backend and frontend.